Two choices shape the commands for installing tau2-bench: which installer to use and where the repository goes. The installer is either `uv`, which may mean writing `uv run` before `tau2`, or `pip` inside a fresh venv. The default location is a `tau2-bench/` subfolder of the current directory. When Claude Code performs the setup, it is told to collect both answers in a single `AskUserQuestion` tool call before running anything, to read the operating system from the environment without asking, and to adjust the commands accordingly. These directions appear in `rightmodel/TAU_BENCH_SETUP.md` in Anthropic's anthropics/cwc-workshops repository.